**A bakery owner who only wanted suggestions**

"Show me what you can do with this," types a bakery owner after uploading a year of sales figures to a small-business analytics tool. She expects a few directions to choose from. The tool's assistant, Claude Sonnet 5.5, begins assembling a full report.

Given an open-ended request, Claude Sonnet 5.5 can start building a presentation, report, or video when the user only wanted ideas. There are two ways to prevent it. The request itself can say that ideas or a plan should come first, for example "list some options before you make anything." The tool's developer can also cover every user through the system prompt:

```text
When the user asks for ideas, options, or a plan, give them that and stop. Don't start building or changing anything until they say to go ahead.
```